**Accumulating session deltas for `agent.message` previews in C#**

To build `agent.message` previews from session deltas, the Anthropic C# SDK has included an accumulator helper since 2026-07-16. That day's release also extended the SDK's API coverage to MCP Tunnels (MCP is the Model Context Protocol). The session delta accumulator and the tunnel support both first appeared in version 12.36.0.